ripgrep is the search program behind the `grep` tool of a self-hosted Claude Managed Agents worker, so any sandbox image that you build yourself has to contain it. Three other packages are required next to it: `curl`, `jq`, and Git. Git has a minimum version, which is 2.38. An image used on Kubernetes needs a suitable `nc` as well, with support for `-z`, `-w`, and IPv6.